**Does your git host count as public?**

A plugin marketplace repository on `huggingface.co`, `gitee.com`, `gitea.com`, `sr.ht`, `codeberg.org`, `visualstudio.com`, `dev.azure.com`, `bitbucket.org`, `gitlab.com`, or `github.com`, or on a subdomain of any of them, falls under stricter pinning rules in Claude Desktop on 3P. If the repository is public or its entry has no credential, automatic installation needs a pin, meaning a full commit SHA in `ref`. Four of Anthropic's marketplaces are exempt when their entry has no `ref`. These ten domains are the code hosts on Claude Desktop's public-host list.